A game studio is writing a Python service that wakes up when its asset-validation agent starts a run and executes the agent's commands on a studio build machine. The developer is unsure which credential this service should present.

In Claude Managed Agents, that service is a webhook-driven worker for a self-hosted sandbox, and it authenticates with the environment key. You generate this key in the Console on the environment's page, and it looks like `sk-ant-oat01-...`. Store it in `ANTHROPIC_ENVIRONMENT_KEY`, store the environment's `env_...` ID in `ANTHROPIC_ENVIRONMENT_ID`, and pass the key to the async client as `auth_token`:

```python
import os
import anthropic

environment_key = os.environ["ANTHROPIC_ENVIRONMENT_KEY"]
environment_id = os.environ["ANTHROPIC_ENVIRONMENT_ID"]
client = anthropic.AsyncAnthropic(auth_token=environment_key)
```

Both values are used again afterwards: they are arguments to `client.beta.environments.work.poller()` and to `handle_item()`.